"Probe SDK Common Issues" is a troubleshooting guide for the Zoom Probe SDK. It ships with the Zoom plugin, a Claude plugin for planning, building and debugging Zoom integrations, which sits in the partner-built folder of Anthropic's knowledge-work-plugins GitHub repository. The guide pairs symptoms with checks for six problems: permissions denied or missing streams, no media devices detected, a video diagnostic that fails to render, a network diagnostic that never completes, report field mismatches in app code, and residual resource usage after diagnostics.